Readability, not a length cap, is why the Claude Code iMessage plugin splits long text, since iMessage imposes no cap. The split threshold is 10000 by default and is stored as `textChunkLimit`. Where the cut falls depends on `chunkMode`, which is either `newline`, favoring paragraph boundaries, or `length`, cutting exactly at the limit. Both keys, together with `mentionPatterns`, are changed through the command `/imessage:access set <key> <value>`.